**Q: How can I tell whether "Claude Code does not support 32-bit Windows" means my OS or just my terminal?**

Run this in the same PowerShell window that showed the error:

```powershell
[Environment]::Is64BitOperatingSystem
```

A result of `True` means the operating system is fine. The `Windows PowerShell (x86)` Start menu entry runs as a 32-bit process and triggers the error on 64-bit machines, so close the window, launch `Windows PowerShell` without the x86 suffix, and run the install command once more. A result of `False` means your edition of Windows is 32-bit, and Claude Code requires a 64-bit operating system.